Jonas, a nursing student in a statistics course, gets the right answer every time he computes a line of fit. Asked what a single far-off point would do to that line, though, he has to guess. More worksheets have not helped, because arithmetic is not his gap.

Claude offers a hands-on alternative. It can build a blank scatter plot right in the conversation. Jonas places the points himself, drags them around, and watches what happens to the fit as he does so. To test his question, he can pull one point far from the rest and see the result. Claude Academy calls this task "Apply a formula as you learn it" and intends it for learners who can do the calculation but do not yet have a feel for it.